A toy manufacturer's approval job fast-tracks every plugin version that isn't flagged as far-reaching, using a simple "not `remote` and not `privileged`" test. Old versions sail through.

That test misreads `reach`, the value the Claude Enterprise Plugins API uses to summarize how far a version extends on members' machines and beyond. Two gaps matter.

`null` passes the test, but it means unclassified, not `contained`. It can appear on a version stored before components were recorded, or when a skill's `SKILL.md` or a command file could not be read. Under today's rules, a version with such an unreadable file is never `contained`: if it is not `remote`, it is `null` or `privileged`.

Age is the other gap. The server normally works out `reach` when a version is stored, under the rules of that time, so an older value can understate it. The job should send `null` and older versions to a person.